AWS PrivateLink is supported on Claude Platform on AWS, the Anthropic-operated Claude platform that is accessed through an AWS account. It connects a customer's VPC (virtual private cloud) to the Claude Platform on AWS endpoint, whose base URL has the form `aws-external-anthropic.{region}.api.aws`.